The performance-report skill in Anthropic's knowledge-work-plugins marketing plugin gives these formulas for paid search and social advertising. Click-through rate (CTR) is clicks / impressions. Cost per click (CPC) is total spend / clicks. Cost per mille (CPM) is the cost per 1,000 impressions. Conversion rate is conversions / clicks. Cost per acquisition (CPA) is total spend / conversions. Return on ad spend (ROAS) is revenue / ad spend.